**The sandbox network proxy and connection failures**

The sandbox network proxy is one of two things to examine when a command running under Claude Code's Bash sandboxing can't connect to a host, meaning a website or server. The question is whether the program that the command runs uses that proxy. Plain `ssh`, `dig`, and most database drivers ignore it, so their connections fail even to allowed hosts. The other thing to examine is whether the host was allowed in the first place.